**`autoMode.allow` entries for routine actions**

`autoMode.allow` is a list in Claude Code settings that describes actions the auto mode classifier should permit from now on. Each entry is a description of a routine action. Put it in settings that the classifier reads, usually `~/.claude/settings.json`, and include `"$defaults"` in the list so the built-in rules stay in place.

```json
{
  "autoMode": {
    "allow": [
      "$defaults",
      "Deploying `my-app` to staging is allowed"
    ]
  }
}
```